**Q: Whose prices apply once a customer links their Claude organization to our app? I've been forecasting as if our own rates carry over to their usage.**

Your forecast needs adjusting. With Linked billing, a beta feature of Claude Platform OAuth on the Claude API, the customer links their Claude organization to your app, and that organization pays for the usage at its own rates. The rates that count belong to the linked organization, not to you.

Customers read this before they approve anything. Anthropic's approval page on `auth.claude.com` has a screen titled **How it works**, which states that the organization pays for this usage at its own rates. The person clicks **Continue** on that screen to move on to the spend limit step.